"How long will that spinner keep turning?" asks the owner of a plant nursery, watching a tag-printing tool wait for Claude to write care instructions. The developer, who never set a limit, is about to build a background thread with a stopwatch to cancel slow calls.

The thread is unnecessary. In the Anthropic Python SDK, a Claude API request times out after 10 minutes unless the code says otherwise, and the `timeout` argument replaces that default. A float is read as seconds:

```python
import anthropic

client = anthropic.Anthropic(timeout=20.0)
```

This client has a 20-second timeout. When a request runs past it, the SDK raises `anthropic.APITimeoutError`. Timed-out requests are also retried according to `max_retries` (2 by default), so the spinner can outlast a single 20-second attempt unless the retry count is lowered as well.